`url`, `path`, and `error` are fields of a download entry, which your application reports in the `state_changes` field of a `browser_state` block for the Claude API's browser use tool (`browser_toolset_20260801`). All three are rendered into text that Claude reads, so treat them as untrusted input. The API quotes and escapes these values in the same way that it handles tab titles.